**Passing directories and files to an MCP server**

A developer who needs a Model Context Protocol (MCP) server to know about particular directories or files can pass them through tool parameters, through resource URIs, or through the server's configuration. As of protocol version `2026-07-28`, those three routes are where existing implementations SHOULD move, and anything newly built SHOULD NOT pick up the older mechanism for the job. That older mechanism, in which the client exposed a list of filesystem locations to the server, is the deprecated feature called Roots.